**Claude for Outlook reports that some writing data could not be deleted**

A message that part of the learned writing data could not be removed points to an identity gap: Office had not yet reported the signed-in user, and an earlier Office identity held data that the add-in could not confirm as yours. Claude for Outlook keeps such data rather than deleting it. To retry, close the add-in, open it again, and repeat the action, which is "Delete what Claude has learned about my writing" under "Writing style" in settings.